A platform calling Claude through the US multi-region endpoints on Google Cloud with Enterprise Frontier Safeguards (EFS, in beta) puts its bucket in `us-west3`, and that endpoint group is the `us` region. EU multi-region endpoints form the `eu` region, whose bucket belongs in `europe-west4`. Global is the `global` region, with a bucket in `us-east4`. EFS uses the word region for each such group of endpoints, and one bucket is required per region in use, so a platform using all three creates three buckets.